A question about a forgotten email password says nothing of Active Directory, and one about reaching internal resources from home says nothing of a VPN. Claude wrote both as trial questions and still linked each to the right knowledge base article: the first to the Active Directory password reset entry, the second to the VPN connection entry. Both answers walked through the article's steps in the sequence the article gave. This exchange comes from Anthropic's IT support example of retrieval, the technique that grounds Claude's responses in a fixed information set.